**Storage destinations** is the part of the Claude Console that shows the status of each customer-owned storage bucket, a customer's own Amazon S3 or Google Cloud Storage bucket used with Enterprise Frontier Safeguards (in beta). It sits on the Data retention page at https://platform.claude.com/data-controls/retention. Select **Organization** at the top of that page to read the bucket statuses there.